**Pulling a document from a connected app into a Claude chat**

To bring a file from a connected app into a conversation, a plain request is enough, such as "Get the Q3 report from my Finance folder." The file lands in the chat where you asked, available for Claude to open and for you to view or download. The permission you chose for the connector tool involved governs the save. This is the saving half of Claude's beta feature named file transfers with connectors.